**Remote Control for every session in VS Code**

*I use Claude Code inside VS Code and want Remote Control on for all my sessions, not one at a time. Is there a single switch somewhere?*

There is one. Claude Code 2.1.203, which came out on July 7, 2026, added a Settings toggle in VS Code labeled "Enable Remote Control for all sessions". Turn that toggle on and Remote Control is enabled across your sessions, as its name says. This addition was listed as a VS Code change. If you can't find the toggle in Settings, check whether you're running a version older than 2.1.203 and update if you are.